For its next release, a cocktail-recipe app for iOS is switching its on-device Claude calls to Claude Opus 5.6. The developer wonders whether the switch touches anything beyond the code.

It does. The app authenticates with App Attest, which lets genuine installations call the Claude API without an API key (through the beta Claude for Foundation Models Swift package, on the OS 27 betas). Claude Opus 5.6 is a Covered Model, as is Claude Fable 5.2, and Covered Models require 30-day data retention. When the app calls one, Anthropic retains the request, including the earlier messages it contains, and the response. A follow-up about swapping gin for vodka is retained along with the earlier conversation sent in that request.

The developer should declare this retention in two places: the app's App Store privacy details and its privacy policy.